**HTTP 410 while paging through Claude API cost data**

An HTTP 410 status in the middle of paging through the Claude API's beta cost report, Get Cost By Dimension (`GET /v1/organizations/analytics/cost`), signals that the cursor sent in `page` is no longer valid. This can happen when the data behind the report refreshed after the cursor was issued. The client has to request the first page again and paginate from there. The value that expired is the `next_page` cursor from an earlier response, so code that loops over `next_page` should handle a 410 by restarting.